**Q: About twenty minutes ago I added our very first `steward:` block and listed our bot in it. PR Steward still isn't touching the bot's pull requests. Did I write it wrong, or is there a delay?**

A delay could explain it. When the `steward:` block in `.claude/skills/steward/SKILL.md` was added less than an hour ago to a repository that had none, Claude Code's PR Steward may not start on bot pull requests on github.com yet. Wait up to an hour, then comment `@claude steward` on the pull request.

If it still doesn't start after that, consider the other causes. PR Steward may be unable to read the block, or a setting such as **Runs for** or **Excluded users** may leave the bot out.